Suppose a Python application on Claude Managed Agents has a custom tool that runs a test suite and sometimes takes over 325 seconds, and real users rely on the application. Either a long call like this one or a call that can need approval is enough to call for the sturdier pattern. The recommended base for such a client is the async reference custom tool loop, not the simple loop that reads `client.beta.sessions.events.stream(session.id)` synchronously.